`client.files.upload` and `file_id` are the two halves of the Claude Files API workflow in the Anthropic Ruby SDK. The upload call sends the file and returns an object with an `id`. That `id` then goes into the `file_id` field of a content block in a `client.messages.create` request. The Files API is out of beta and needs no beta header on SDK 1.64.0 or later.

```ruby
require "pathname"

file = client.files.upload(
  file: Anthropic::FilePart.new(Pathname("manual.pdf"), content_type: "application/pdf")
)

block = { type: "document", source: { type: "file", file_id: file.id } }
```

The `block` hash belongs in the `content` array of a user message.